A typo turns `--profile studio` into `--profile stuido` in a helper script for a pottery-class booking site. The developer has `ANTHROPIC_API_KEY` exported and assumes the Anthropic CLI, `ant`, will fall back on it. The request fails instead.

From `ant` 2.17.0, this is the defined behavior. Passing `--profile <name>` makes the request ignore `ANTHROPIC_API_KEY`, `ANTHROPIC_AUTH_TOKEN` and `ANTHROPIC_BASE_URL`, and the request fails when that profile doesn't exist or isn't logged in. The exported key is therefore no safety net for a misspelled name.

There is one exception: the request doesn't fail for this reason when `--api-key-stdin` or `--auth-token-stdin` passes a credential. For the booking site, the fix is to correct the name so that it points to an existing, logged-in profile. Note that `ant beta:worker` ignores `--profile` altogether.